**Two questions, four call shapes: a map of the Anthropic Python SDK**

Every basic Messages request in the Anthropic Python SDK answers two independent questions. Does the program block or run under asyncio? Does it want the whole reply at once or a stream of events? The library, which gives Python applications access to the Claude API, supports all four combinations.

The first question selects the class. `Anthropic` blocks, and `AsyncAnthropic` is awaited. The second question is settled by `stream=True`, which delivers the response as Server-Sent Events (SSE).

| | Whole reply | Raw events |
|---|---|---|
| `Anthropic` | `client.messages.create(...)` | add `stream=True`, loop with `for event in stream` |
| `AsyncAnthropic` | `await client.messages.create(...)` | add `stream=True`, await the call, loop with `async for event in stream` |

The top-left cell, written out:

```python
from anthropic import Anthropic

client = Anthropic()
message = client.messages.create(
    model="claude-opus-5-6",
    max_tokens=1024,
    messages=[{"role": "user", "content": "Hello, Claude"}],
)
for block in message.content:
    if block.type == "text":
        print(block.text)
```

The reply is a set of typed blocks, which is why the loop tests `block.type` before touching `block.text`.

The bottom-left cell keeps the arguments unchanged and alters only the scaffolding:

```python
import asyncio
from anthropic import AsyncAnthropic

client = AsyncAnthropic()

async def main() -> None:
    message = await client.messages.create(
        model="claude-opus-5-6",
        max_tokens=1024,
        messages=[{"role": "user", "content": "Hello, Claude"}],
    )
    print(message.content)

asyncio.run(main())
```

In the right-hand column, both clients share one interface, and `print(event.type)` inside either loop shows which events arrive.

Beyond these call styles, the SDK integrates with Amazon Bedrock, Claude Platform on AWS, Microsoft Foundry, and Claude Models on Google Cloud in both its Anthropic managed and Google managed forms.